The cut point in keep-tail compaction (beta, Claude API) separates the older messages to be summarized from the recent ones kept verbatim, and it must not leave a tool call open. Each tool call and its result belong on the same side of the cut. When the messages in the compaction request finish with an `assistant` turn whose tool call has no result yet, the API rejects the request.